Several minutes without answers from sessions, plus some failed API requests, is what skipping the reconnect step can cost when PgBouncer's mode changes under running self-hosted Claude Managed Agents servers. It happens if PgBouncer switches without a restart and the servers are left running. The full move from transaction mode to session mode therefore has two parts: change the mode wherever it is defined, counting database or user overrides, and then reconnect the servers. The setting is `pool_mode`, found in `pgbouncer.ini` or your provider's settings, and its new value is `session`.